Distributing session instructions for Claude Code through a plugin is possible with an approach that is roughly equivalent to CLAUDE.md but more flexible. That comparison is made in the README of Anthropic's Explanatory Output Style plugin, which itself delivers its instructions to every session this way. The approach is the SessionStart hook pattern: a hook that adds context whenever a session starts.